A client that reads organization activity from the Compliance API on Claude Platform receives the same `Activity` objects whichever consumption method it picks, so the decision concerns what the client remembers from call to call. Carrying a cursor from one response into the following request is called cursor-driven incremental reading. Querying periodic time ranges limited by `created_at.gte` and `created_at.lt` is called window polling. These are the two patterns that the Activity Feed supports.